If you want email automation that can be altered while the core system stays untouched, that combines mailbox operations with Claude's reasoning, that validates AI responses against a schema for type safety, and that leaves a log of every run with its timing and outcome, the Claude Agent SDK email-agent demo (anthropics/claude-agent-sdk-demos) claims all four for one design. That design is its listener pattern, built from TypeScript files that handle email events.